**`generate_haiku_prompt(question)`**

`generate_haiku_prompt(question)` is the orchestration function in the Claude Cookbook recipe "Using Haiku as a sub-agent." It places the user's question inside a request to Claude Opus 5.5, asking for a specific prompt that the Claude Haiku 5.5 sub-agents can use to extract information from earnings PDFs. The request goes through the Anthropic Python SDK with the model ID `claude-opus-5-5` and `max_tokens` set to 2048.

```python
response = client.messages.create(model="claude-opus-5-5", max_tokens=2048, messages=messages)
```

The recipe invokes it as `haiku_prompt = generate_haiku_prompt(QUESTION)`.